An operations lead at an online retailer sorts huge numbers of product listings with a low-cost model. A larger model does the job more accurately, but he can't afford it at that volume. Anthropic announced an option for this situation on December 3, 2024, when distillation for Claude 3 Haiku became available in preview through Amazon Bedrock Model Distillation.

Distillation transfers knowledge from a larger model to a smaller one. Anthropic said that with it, Claude 3 Haiku can achieve significant performance gains, "reaching Claude 3.5 Sonnet-like accuracy for specific tasks." The claim is limited to specific tasks and does not extend to everything Claude 3.5 Sonnet does. Anthropic also said the distilled model keeps the same price and speed as Claude 3 Haiku, which it described as its most cost-effective model from the last generation.